Writing `.claude/approvals.yml` by hand is optional, since Claude Code can draft or edit that Claude Approvals policy file from a description of the wanted rules. The file sets who has to approve a GitHub pull request. With Claude Code v2.1.331 or later and feature-flag fetching, open the prompt in the repository and put the request after the command `/claude-approvals`:

```text
/claude-approvals let Claude approve when Code Review passes
```